**Q: Okay, confession: I run four Claude Code sessions side by side and I just typed a prompt into the wrong one, again. They all look identical. Help?**

Use `/color`, a built-in Claude Code command that changes the prompt input color:

```
/color
```

It is useful in exactly your situation, when 3–5 sessions are open and you need to tell them apart at a glance. Give each of your four sessions a different prompt input color, and the color tells you which one you are about to type into. Light or dark mode is a separate setting, which you change in `/config`.